An engineer inherits a recycling company's Claude integration with no handover notes. Every call to the pickup schedule tool fails, and two colleagues disagree about whether the certificate authority (CA), the issuer of the proxy's certificate, was ever registered.

A fingerprint comparison settles the argument. The integration runs on an MCP (Model Context Protocol) tunnel in Claude Enterprise, whose proxy logs `tls handshake failed` for each request when the install's CA isn't active on the tunnel.

Print the fingerprint of the CA that the install uses. Then have an Owner (Owner or Primary Owner) open the tunnel's page from **Organization settings > Tunnels** in claude.ai, and compare the fingerprint with **Certificates** there. If the CA is active, look at the other causes: an underscore in the route name, an expired server certificate, or your own certificate missing a requirement.